**"The configuration is no longer valid" in the Anthropic Terraform provider's REVIEW.md**

"The configuration is no longer valid" is the first class of breaking change in REVIEW.md of the Anthropic Terraform provider. It covers a resource type, data source, argument or attribute removed or renamed rather than deprecated; an optional item made required, or a required one added; and a changed type or shape, such as string to number, list to set, one object to a list, or an attribute turned into a block:

```
x = {}
```

```
x {}
```

It also covers a value newly required to be known at plan time, and a referenced computed or data source attribute removed, retyped or made unreadable.